**Why a cleanup of `logs/*/*` gets flagged in Claude Code**

Until a command like `rm -rf logs/*/*`, `rm -rf logs/*/`, or `cd logs && rm -rf a/*` actually runs, Claude Code has no way to know which directories it will reach. That uncertainty is enough for special handling. Some, though not all, `rm` targets ending in `/*` or `/*/` are treated as critical paths, the name Claude Code gives to directories it protects from `rm` and `rmdir`, such as the filesystem root and your home directory.